**Advisor tool: the quality and cost tradeoff**

The advisor tool (beta, Claude API) delivers quality close to what the advisor model would reach alone, while the bulk of token generation happens at the executor model's rates. The executor is the faster, lower-cost model doing the task, and the advisor is the higher-intelligence model it consults. The gain is not constant: it shrinks as the executor's own capability approaches the advisor's.